`includeGitInstructions` is a Claude Code setting introduced in version 2.1.69 (March 5, 2026). It gave users a way to remove the built-in commit and PR (pull request) workflow instructions from Claude's system prompt. An environment variable for the same purpose was added alongside it in that release:

```
CLAUDE_CODE_DISABLE_GIT_INSTRUCTIONS
```